**Troubleshooting: Finding Claude Science App Work on Your Computer**

These entries cover the standalone Claude Science desktop app, whose work you add to Claude at claude.ai/move-claude-science by choosing an **orgs** folder.

**Problem: You don't know where the app stored your work.**
By default it's in a folder named `.claude-science` in your home folder. If you picked another location, the app shows it under Settings > Storage > Data location. A location chosen in Settings is also recorded in `.claude-science/config.toml`, on the line that starts with:

```
data_dir =
```

**Problem: Earlier projects are missing after you added work from your chosen location.**
When you chose another location, `.claude-science` may have its own **orgs** folder containing earlier projects. Add work from both places, one at a time.

**Problem: You uninstalled the app.**
Uninstalling leaves your work in its data folder, so you can still add it to Claude. The exception is on Windows, where uninstalling with `--purge` permanently deletes the work. If the app is still installed, don't use that flag.

**Problem: You want to reinstall the app to get your projects out.**
The app isn't available to download any more, for a reinstall or for another computer. You don't need it, or access to it, to add your work to Claude.

**Problem: Some files Claude produced didn't come over.**
The app clears files that Claude made but didn't save as artifacts or into your folders. Some results of remote jobs fall into this group, and they don't come over to Claude. Results that stayed on your cluster or server can still be copied from there.